**What helps when a new session starts empty**

Suppose a research agent built on the Claude API finishes a first session, and a follow-up task opens in a fresh session with an empty context window. Compaction, which summarizes a long conversation, has no conversation to summarize at that point. Tool-result clearing, which removes old tool outputs, has none to remove. Each of them acts on the context that is live right now and gives no persistence across sessions. The feature that lets the second session read the first session's findings is the memory tool (`memory_20250818`).